`otlpTracesEnabled` is a boolean managed-configuration key for Claude Desktop on 3P, meaning third-party deployments, and the app labels it "Export traces". Available since version 1.22209.0, it makes Claude Desktop also export OpenTelemetry traces to your collector. The key depends on `otlpEndpoint`: when no `otlpEndpoint` is configured, setting `otlpTracesEnabled` does nothing.